Server-Sent Events (SSE) let the HTTP service of a Claude support chatbot stream responses to its client in real time. The HTTP service here is the developer's own API wrapper around the chatbot code, and SSE is one characteristic it could have. Streaming thus need not end at the call to Claude: it can continue from the wrapper to whatever the customer is using. The result is a smooth, interactive experience when working with large language models (LLMs).